**Q: If Canva reports the job succeeded, the design is fine and canva-creator can just paste the thumbnail link into chat. Isn't the export step redundant?**

No. The canva-creator skill in Anthropic's small-business plugin always exports a design to a permanent PNG before presenting it, because job success doesn't mean the design rendered correctly. The export is what Claude checks visually for problems such as a placeholder landscape or gray rectangles where a photo should be.

The thumbnail link has its own problem. The skill never embeds `design.canva.ai` URLs in messages because they expire, within minutes for autofill thumbnails. Permanent export URLs, such as those on `export-download.canva.com`, do not expire.